Priya maintains a support bot that gains an order-lookup ability once a customer signs in. Her first version swapped in a longer list of tools at that moment, and she saw that the requests stopped hitting the prompt cache.

That result is expected: changing `tools` in the middle of a conversation misses the prompt cache for everything sent so far. The `inline-tools-2026-09-15` beta sends a tool change as a message instead. In the Anthropic TypeScript SDK, the tool runner `BetaToolRunner` does this through two methods, `addTools()` and `removeTools()`. On every request, `tools` is still sent exactly as it was first passed.

Priya creates the runner with `anthropic.beta.messages.toolRunner()` and `betas: ['inline-tools-2026-09-15']`, keeps the original `tools` array, and calls the methods as customers sign in and out:

```ts
runner.addTools(orderLookupTool);    // after sign-in
runner.removeTools(orderLookupTool); // after sign-out
```